An asset manager has a portfolio review coming up. He needs numbers from financial models, a view of the market, and some idea of which buildings may need repairs soon. He would like to ask for all of this in ordinary sentences.

His job and his questions match the audience of the Yardi Virtuoso plugin for Claude. The plugin is meant for investment, property and asset management professionals, and they query it in natural language, meaning everyday wording. Its Claude marketplace listing names four kinds of material that these professionals can query: financial models, predictive maintenance insights, market analysis and portfolio data. His question about upcoming repairs falls under predictive maintenance insights, and the rest of his review draws on the other three. With Yardi Virtuoso added to Claude, he phrases each request as a plain question.